**Q: I assumed prompt caching on the Claude API was handled in our multi-turn chat service, yet cache reads sit at zero. Where do I start debugging?**

Read the loop that makes the calls and check two things.

1. **Is a cache breakpoint set?** Confirm it in the code that builds the request instead of assuming someone added it.
2. **Does anything change earlier content between calls?** Look for code that edits, trims or reorders earlier messages, `system` or `tools` from one call to the next.

Record what you find either way. If nothing modifies earlier turns, you've ruled that out. If something does, note exactly where it happens; `/claude-api preserved-thinking-migration` is the follow-up for that case. Afterward, use the code or logs to verify that caching works, for example by seeing cache reads above zero.